Whenever it's told a secret is a duplicate, a dairy cooperative's setup script overwrites the stored one. A reviewer flags that as risky, and she's right.

The Claude Tag API (beta, Claude Enterprise organizations only) returns `credential_already_exists` (`409`) when the Bundle already has a credential with the same `allowed_hosts` and `path_prefixes`. Its ID is in `error.details.credential_id`. The script should branch on how it got there:

- **It resent a request to add a credential.** The existing credential is usually the one that the first request added, so nothing more is needed.
- **Any other case.** Read the existing credential before changing it. It might hold a secret that someone else stored, and you can't restore that secret afterward.